# Worked example: a Zoom Web SDK join that fails

A developer has embedded a Zoom meeting in a web page, and the join fails without a clear reason. The Zoom plugin in Anthropic's knowledge-work-plugins repository has an "SDK Logs & Troubleshooting" reference that lays out a method for this case.

The developer starts by making the failure visible. That means enabling verbose logging, printing the signature and meeting number, and attaching `success` and `error` callbacks to `client.join`:

```javascript
// Web SDK - enable verbose logging
ZoomMtg.setLogLevel('verbose');

// Check signature
console.log('Signature:', signature);
console.log('Meeting:', meetingNumber);

// Verify callback
client.join({
  // ...params
  success: (res) => console.log('Join success:', res),
  error: (err) => console.error('Join error:', err)
});
```

On a Video SDK project, the web logging switch would be `client.init('en-US', 'CDN', { debug: true });` instead.

The two printed values match the two possible causes of "Join failed" that the reference names. The first is an invalid signature, and the fix is to check how the JWT is generated: `exp` should be about 10 seconds after `iat`, although `iat` can be up to 2 hours in the past. The second is a meeting that is not found, so the developer verifies the meeting number and confirms that the meeting hasn't ended.

If a numeric code turns up in the output, the developer reads it against the codes listed for all platforms: 1 is a generic error, 2 an invalid argument, 3 an invalid token and 4 a timeout. A 0 is listed as success. The reference advises checking the SDK docs on seeing it, since 0 often means success rather than error.